**The workspace definitely exists, I can see it in the Console, yet setting its rate limit gives "404". What else could be "not found"?**

The rate limit group, most likely. The Set Workspace Rate Limits endpoint in Claude's Rate Limits API returns 404 in two cases: the workspace isn't found, or `rate_limit_id` names a group that the workspace can't use. To see which groups you can set limits for, call the workspace list endpoint with `include_inherited=true` and use a `rate_limit_id` from that response. IDs differ among organizations, so one copied from another organization needs to be looked up again.

The 400 status covers different problems: an invalid request, or a workspace that has been archived.